**Q: How long did Cyera's Cowork rollout take, and what got people to use it?**

Cyera's AI team rolled out Claude Cowork to the entire company, roughly 1,500 employees, in 17 days. A brief pilot came first, used to iterate on feedback from cross-departmental leaders. Anthropic's case study credits several efforts with driving rapid adoption: a full day of livestreaming that showed the tool's capabilities, office hours held twice a week, and 20 dedicated sessions for specific departments. It also credits close partnership with the data and RevOps teams, which aimed to make sure the tool would provide actual value to a wide range of employees.